**Q: If agent polling is unreliable, why can't my MCP host app just call the status and result tools itself?**

Because no common shape exists for it to rely on. SEP-1686 (created 2025-10-20), the Model Context Protocol (MCP) proposal for tasks, stated that it is impossible for the host application to take ownership of orchestrating split tools, meaning one long-running operation exposed as separate tools for starting work, checking status and fetching the result.

Tool-splitting is based on convention, and MCP servers may implement it in different ways. One server might expose three tools for a single conceptual operation, such as `start_long_running_tool`, `get_long_running_tool_status(token)` and `get_long_running_tool_result(token)`. Another might expose more, in the case of complex, multi-step operations. The proposal introduced a task primitive and task ID for querying state and results instead.